**Leaving room for thinking and tool calls**

Thinking and tool calls need space in the output budget whenever Claude Sonnet 5 runs with its effort parameter at `high`, `xhigh` or `max`. That budget is `max_tokens`. Set too tightly for a long task, it can be spent mostly on adaptive thinking, so the answer is cut short and the response reports:

```text
stop_reason: "max_tokens"
```

Two fixes exist: a larger `max_tokens` value, or a step down to `medium` effort.